Before paying for new countertops, Nadia wants to know how they hold up in real kitchens. Her renovation spreadsheet lists several quartz brands in a mid-range package, but prices and quality scores do not tell her what goes wrong later.

Research, a feature in Claude, is suited to learning more about products and materials before committing to a purchase. Nadia uses Research and asks Claude to look into the quartz countertop brands in her package. Her questions are concrete: what contractors say about installation issues, whether staining or etching complaints are common after a few years, and whether any of the brands have had quality problems or recalls. She asks before placing the order, while she can still pick a different material.